A paraplanner tidying a long briefing thinks the references next to some numbers look bulky. She asks whether they could have been trimmed to just a title.

Under the `/pre-meeting` skill of the Claude for Financial Advisors plugin, they stay nearly whole. A citation in the prep doc always names the system it came from and keeps its citation id and page, so a reader can tell which system to check the figure against, and where. The skill gives Claude three instructions: carry the citation in the form the read gave it, add the system's name where that form lacks it, and shorten nothing except the document's name. A long document title may therefore appear abbreviated, but the system's name, the citation id and the page remain.